**Q: Any real token numbers for Programmatic Tool Calling? I want a concrete figure.**

The Claude Cookbook's Programmatic Tool Calling (PTC) example from November 24, 2025 gives one. PTC is the Claude API feature in which Claude writes code that calls tools from the code execution environment. In that run on claude-sonnet-4-6, the code made 8 calls to a mock `get_expenses` tool, which can return several hundred records per employee. The response that followed those calls used 4,751 input tokens and 679 output tokens, 5,430 in total. Input stayed small because the code reduced the expense data to a short printed summary before the model read it. These counts cover that single response in that example, not the whole conversation.